**Q: Our repo has an .editorconfig. The C# LSP plugin for Claude Code supports that for formatting, correct? And can it jump to definitions?**

Correct on both counts. Code formatting with .editorconfig support is one of the key features named in the C# LSP plugin's Claude marketplace listing, and go-to-definition is another. The listing names three more. Find references locates the places where a symbol is used. Automatic error detection and reporting flags errors in the code. Smart suggestions are based on the context of your project. All of these apply to C# work in Claude Code, with the csharp-ls language server powering the plugin.